**Q: A colleague told me the Sequence connector for Claude includes tools to create invoices and edit prices, and that the tool set is final. True?**

Neither claim matches the Claude marketplace listing. It names 18 tools, and apart from `whoami`, every name starts with "get" or "list". They cover customers, invoices, billing schedules, products, prices, credit notes and revenue:

`getBillingSchedule`, `getCreditNote`, `getCustomer`, `getInvoice`, `getInvoicedRevenue`, `getOutstandingInvoices`, `getProduct`, `getRevenueJournal`, `getRevenueWaterfall`, `listCreditNotes`, `listCustomerAliases`, `listCustomers`, `listInvoices`, `listPrices`, `listProducts`, `listRevenueJournals`, `whoami`, `listBillingSchedules`.

No create or edit tool appears among them. The set is not presented as final either: the listing notes that "more tools are coming soon."